`pdftoppm`, the Poppler tool that renders a PDF into slide images in Anthropic's pptx skill, zero-pads its output filenames based on page count. According to the skill (`skills/pptx/SKILL.md` in anthropics/skills), a deck under 10 pages yields names like `slide-1.jpg`, a deck of 10-99 pages yields `slide-01.jpg`, and a deck of 100 or more pages yields `slide-001.jpg`. These names come from the command:

```bash
pdftoppm -jpeg -r 150 output.pdf slide
```